After reading a plain-text copy of a lease, a property administrator notes "fix the rent figure on line 48" and wonders whether that note is enough to find the spot in the Word file itself. It is not. The docx skill in the resume-generator demo of anthropics/claude-agent-sdk-demos warns against using markdown line numbers, because they don't map to the XML structure. A .docx file is essentially a ZIP archive of XML files and other resources, and the tracked changes are implemented in that XML.

The skill lists four location methods for finding changes in the XML:

- Section or heading numbers, such as "Section 3.2" or "Article IV".
- Paragraph identifiers, if the paragraphs are numbered.
- Grep patterns, meaning text searches, with unique surrounding text.
- Document structure, such as "first paragraph" or "signature block".

The administrator's note works once it cites the clause heading or a unique phrase beside the figure.